For API accounts whose agents should carry out routine tool calls automatically, Anthropic added an automatic choice to the permission policies in Claude Managed Agents. The addition appeared in Anthropic's changelog on September 10, 2026, with API given as the account type. That automatic option is called the auto permission policy.